The Omni Analytics plugin for Claude supports four kinds of activity, according to its Claude marketplace listing. Users can ask questions about their business. They can explore content that their team has already built. They can build new dashboards and custom apps. They can also set up schedules and routines. The plugin therefore covers both looking at existing work and creating new work.